**Spot-checking Claude's summary of a long tenancy agreement**

*Claude summarized a 40-page lease for my app, and users keep asking "where does it say that?" Short of rereading everything, how can they tell?*

Use the citations feature of the Claude API. You send the lease as a document in the Messages API with citations enabled, and Claude's answer comes back with the exact passages that support each claim. A statement about the notice period, for instance, arrives together with a pointer to the text it rests on. That gives you three things: a way to trace where a claim originated, a way to verify it against the original wording, and source passages you can display to your users. All active Claude models support the feature. It cites text only, so images inside the document can't be referenced.